Anyone tracing HTTP traffic from a Claude application, or working out which route to call for a token count, is looking for one method and one path. The method is `POST` and the path is `/v1/messages/count_tokens`. Together they identify the Claude API endpoint named `count_tokens`, which is the accurate way to count tokens for Claude models and the one to use in place of OpenAI's `tiktoken`.